The best way to learn the models, in one Ramp engineer's opinion, is a vanilla Claude Code setup. His own has a simple CLAUDE.md and not many plugins, skills or MCPs, runs in iTerm2 across as many panes as his monitors allow, and skips the IDE. Subagents and adversarial review get a good amount of use. He credited Boris Cherny's Twitter posts as the inspiration when he described it on Office Hours; the engineer is Ramp Staff Software Engineer Austin Ray.